Stale repair tickets pile up at an e-scooter rental company, and a developer wants an agent to close them each evening. He spends an hour trying to write grading criteria and can't name anything to grade.

That difficulty points to the answer. A Claude Managed Agents scheduled deployment (beta header `managed-agents-2026-04-01`) starts each cron-fired run with either `user.message` or `user.define_outcome`, the event that pairs a deliverable with a rubric. Work that consists of changing records in outside systems, like filing, escalating or closing tickets, leaves no artifact for the grader to score, so it starts with `user.message`. The same holds for conversational runs and runs with no checkable output.

```json
"initial_events": [
  {"type": "user.message", "content": [{"type": "text", "text": "Close repair tickets whose scooters are back in service."}]}
]
```

A run that produces a report, a dataset or a PR would use `user.define_outcome` instead, even if it then emails or posts the result.